**How does the assistant actually approach a question once it's hooked up to MotherDuck?**

The MotherDuck listing in the Claude marketplace compares it to a data analyst. With the integration connecting it to your MotherDuck data warehouse, the AI assistant is described as "exploring, validating, analyzing, and visualizing data iteratively to answer your questions." Two details in that description matter. Validation is named as one of the four activities, alongside exploration, analysis and visualization. The work is also iterative, meaning the assistant goes through the data in repeated steps on its way to an answer.